Claude asks a freight broker's assistant for two things, a slow carrier bid and a quick address check, and the response stops with `tool_use`. It also contains a `server_tool_use` block without a result. Meanwhile, an earlier customs estimate has just finished.

All of it fits in one `user` message on the Claude Messages API. With async tools, a call's first result can be a running result, which says that work continues, so the carrier bid gets one. The address check gets its ordinary result. The customs estimate goes in the same message as a late result, the follow-up to an earlier async call.

Two limits apply while the server tool or MCP connector call is unfinished. The message can contain only `tool_result` blocks. And if Claude called the wait tool, the app must not hold that wait call; the API runs the unfinished call only when the next request is sent.